**Any way to see how far along a background eval is?**

*My `/claude-api hillclimb` round has been going for a while, and I'd love a rough idea of the time left without interrupting it.*

The eval scaffold's runner reports its own progress. Every 30 seconds it prints a line of this form:

```
k/N done ... ~Ns left
```

The first part shows how many are done out of the total, and the last part is the approximate number of seconds remaining. The runner mirrors that line to `vN/progress.txt`, where `vN` is the current round's directory, so you can read the file while the job runs. If you ask in the session how the run is going, the one-line answer comes from this progress line.